An IT team that wants to watch network quality, find the cause of problems and follow performance across many Zoom sessions needs telemetry that arrives in near real time. For Zoom Meetings, Webinars and Phone, the partner-built Zoom plugin for Claude (in Anthropic's knowledge-work-plugins repository on GitHub) points to Zoom's Quality of Service Subscription, known as QSS, as the feed that supplies this QoS data.